Every Friday, a bookkeeping startup wants its coding agent to pick up a new cleanup job on the invoice-parsing scripts. The agent and its environment were set up weeks ago, and the Rust backend holds both IDs. What the developer lacks is the call that begins a run and returns something to refer to it by.

In Claude Managed Agents, a run like this is a session. The Anthropic Rust SDK starts one with `client.beta().sessions().create(params).await?`, which takes a `SessionCreateParams` value. The new session's identifier is `session.id`.

```rust
use anthropic::types::beta::sessions::SessionCreateParams;

let params = SessionCreateParams::builder()
    .agent(&agent_id)
    .environment_id(&environment_id)
    .build();
let session = client.beta().sessions().create(params).await?;
println!("Started {}", session.id);
```

The method is beta, and it adds its beta header itself. Among the cloud platforms' clients, only `platforms::aws` and `platforms::google_cloud` have it. The backend keeps `session.id` because streaming and sending events both need it.